The idle cleanup limit in self-hosted Claude Managed Agents is the time that a session may stay idle before its `/workspace` files are deleted. Every rollback disables it, and putting it back later carries a risk. Days when cleanup was disabled still add to each session's idle time. When the limit applies again, any session that has already exceeded it can lose its `/workspace` files within minutes. Copy out whatever you want to keep before you restore the limit.